Agentic workloads that move to Claude Opus 5.6 from Claude Opus 4.1, 4.5, 4.6, 4.7 or 4.8 have a feature to experiment with during the migration of their Messages API code. That feature is task budgets, which is in beta. The suggestion is aimed at agentic work and appears on the migration list for those five older Opus models.